Claude Fable 5 allowed Nate Schmidt's team at Cursor to take up projects it had shelved: rewrites everyone agreed would be better but nobody could justify spending weeks on. "It lowers the activation energy to work on these types of tasks," Schmidt said in Anthropic's July 2026 customer story. "It lets us move in search of a global optimum rather than a local one." Coordination changed too. Before touching shared code, he has an agent read his teammate's recent commits and flag conflicts.